The Executive Summary is the opening section of the memo template in the internal-investigation skill, found in the employment-legal plugin of Anthropic's claude-for-legal repository. It is written last even though it appears first. In 2-3 paragraphs it states the allegation in plain terms, summarizes the investigation's scope and methodology, lists key findings in bullet form as Sustained, Not Sustained or Inconclusive, and gives the recommended actions.